A tram operator wants one certificate authority per depot, three in all, behind the single private link that its maintenance agent uses. The platform engineer also wants visible proof that each upload has landed.

Three will not fit at once. An MCP tunnel, the Claude Platform research preview that routes traffic to MCP servers in a private network, holds no more than two active CA certificates. Two are allowed so that an old and a new certificate can overlap during rotation without downtime.

Confirmation appears on the tunnel's detail page in the Claude Console. After an admin clicks **Add certificate** in the **Certificates** section and submits the certificate, the slot count on the section header goes up, and the certificate list shows the new entry's fingerprint and expiry.